Intake, memo and status files are where substantive legal analysis belongs when a law school clinic uses the legal-clinic plugin from Anthropic's claude-for-legal GitHub repository. A student who wants to write up the legal reasoning on a case puts it there. The per-case record of calls, emails and letters has a narrower job, holding the facts of each contact and leaving legal strategy out. Storing analysis is therefore listed among the things that the skill keeping this record, `/client-comms-log`, does not do.